What does `length` mean for a knitting pattern: centimeters of fabric, meters of yarn, or number of rows? A craft marketplace's Java developer sees how ambiguous the field name is and wants the meaning stored beside the field, not in a distant prompt string.

Structured outputs give Claude a JSON schema, and the Claude Java SDK fills that schema's descriptions from two Jackson annotations in `com.fasterxml.jackson.annotation`:

```java
import com.fasterxml.jackson.annotation.JsonClassDescription;
import com.fasterxml.jackson.annotation.JsonPropertyDescription;

@JsonClassDescription("One knitting pattern offered for sale")
static class Pattern {

    public String name;

    @JsonPropertyDescription("Total yarn needed, in meters.")
    public int length;
}
```

`@JsonClassDescription` goes on the class and describes the object as a whole. `@JsonPropertyDescription` goes on a field or on a getter method and describes that single property. Supply the class through `.outputConfig(Pattern.class)` when building a request for a supported model such as `Model.CLAUDE_OPUS_5_6`. Keep it top-level or `static` nested, since Jackson can't instantiate non-static inner classes.